# Briefing: four Workspace values that carry conditions

**Subject:** the `anthropic_beta_workspace` data source of the Anthropic Terraform provider (`anthropics/anthropic`), which is public beta software. The data source returns read-only settings for a Workspace. Four of them mean something narrower than their bare value suggests.

**The default inference geo applies only to some requests.** `data_residency.default_inference_geo` takes the value "global" or "us". It is used when a request omits the inference geo parameter.

**The storage region is fixed at creation.** `data_residency.workspace_geo` gives the geographic region where workspace data is stored. It is immutable after the Workspace is created, and "us" is the only available value. A Workspace's default inference geo and its storage region are separate attributes, and only the first offers "global".

**A disabled review setting needs Anthropic's approval as well.** `inference_data_privacy.human_review` is the Workspace's human review setting, and its `type` reads "enabled" or "disabled". Anthropic's human review is off only while two things hold together: the setting is `disabled`, and Anthropic's approval stands.

**Zero data retention holds even with storage attached.** `inference_data_privacy.safeguards_storage` reports where the data retained by Anthropic's safeguards systems goes. When it is `none`, the organization's zero data retention applies, and this is so even if the Workspace still has External Storage attached. A recent change to this setting may not have taken effect yet.

The last two values sit under `inference_data_privacy`, which Terraform reads only if `efs-2026-10-01` is in `betas`.